**Testing the CopilotKit finance assistant without an Anthropic API key**

Someone who has neither Anthropic credentials nor a provisioned agent can still check most of Anthropic's CopilotKit finance assistant demo. Only a live agent turn is unavailable. After `npm install && npm run build`, four variables receive fake values and `PORT` is set to 8799:

```sh
ANTHROPIC_API_KEY=sk-ant-test ANTHROPIC_ENVIRONMENT_ID=env_x \
  ANTHROPIC_AGENT_ID=agent_x ANTHROPIC_AGENT_VERSION=1 PORT=8799 npm start
```

This credential-free procedure appears in `verify`, the Claude Code skill of the copilot-kit-ag-ui demo in the claude-quickstarts repository.